**The shape of a cited response in the Messages API**

With citations enabled on a document, a Claude API response does not arrive as one run of text. Its `content` array holds several `text` blocks. A block that states a supported claim carries a `citations` list, while connecting words can sit in blocks that have no `citations` field at all.

```json
{
  "content": [
    { "type": "text", "text": "According to the document, " },
    {
      "type": "text",
      "text": "the grass is green",
      "citations": [
        {
          "type": "char_location",
          "cited_text": "The grass is green. ",
          "document_index": 0,
          "document_title": "Example Document",
          "start_char_index": 0,
          "end_char_index": 20
        }
      ]
    }
  ]
}
```

The first block is a lead-in with nothing to cite. The second makes a claim and names its support. Note that the claim's `text` and the citation's `cited_text` differ: `cited_text` is the exact passage from the document, and it does not count toward output tokens.

The kind of document cited determines the citation type, and one response may contain all three kinds:

- Plain text produces `char_location`, with `start_char_index` and `end_char_index`.
- A PDF produces `page_location`, with `start_page_number` and `end_page_number`.
- Custom content, where the developer supplies the chunks as a list of blocks, produces `content_block_location`, with `start_block_index` and `end_block_index`.

All three types share `document_index` and `document_title`. The index begins at 0 for the first document. A request holding a text file, a PDF and a custom content document in that order yields indices 0, 1 and 2, which lets an application tie each claim to the correct document.